**Putting your secret where a Claude Tag credential already covers the hosts**

Two routes let your credential replace one that has the same hosts and path prefixes in a Bundle. When the types differ, the existing credential must be deleted, with no undo, and your request sent again, which can still fail with a different error. When the types are equal, update the existing credential with your secret and settings plus `null` for every optional field you don't use, and optionally delete the credential you had been updating. Read it beforehand, because another person's secret can't be restored. The Claude Tag API (beta, Claude Enterprise organizations only) flags this situation with `409` and `credential_already_exists`.